**Q: My understanding is that Zoom Phone user policy scopes only come with `:admin` or `:master` on the end, never bare. Is that so?**

That's right. In the Zoom plugin's granular OAuth scopes reference, kept in Anthropic's `knowledge-work-plugins` repository, the two user policy endpoints are listed only with suffixed scopes. Get user policy details uses `phone:read:user_policy`, and Update user policy uses `phone:update:user_policy`, in these forms:

```
phone:read:user_policy:admin
phone:read:user_policy:master
phone:update:user_policy:admin
phone:update:user_policy:master
```

This sets user policy apart from Zoom Phone user endpoints such as the profile and calling plan calls, which also list an unsuffixed scope like `phone:read:user` or `phone:update:calling_plan`.